**Permission mode of migrated scheduled tasks in Claude Desktop**

A scheduled task's permission mode doesn't always survive migration to the Enterprise Admin Console. If the task ran in any mode other than Auto or bypass permissions mode, it arrives without its permission mode. The same holds for a task whose tab (Claude or Code) doesn't offer Auto when the device migrates, even if the task ran on Auto before. The user has to set the mode again, and until they do, any run of that task that needs an approval waits for them.